**New to the Claude API. How do I find out how big my prompt is in tokens without actually running it?**

The Token counting API answers that. Added to the Claude API on November 1, 2024, it determines the total number of tokens in a message prior to sending that message to Claude. You get the size first and can then decide whether to send the prompt as it is or shorten it.

For example, an app that lets users paste in long text can count the tokens, and trim the input if the number is higher than the app wants to send. The Token counting API has required no beta header since December 17, 2024.